**Where's the HIPAA switch in the Claude Console? I've clicked around and can't find it.**

Go to the Data privacy page at `platform.claude.com/data-controls/privacy` and look for the **HIPAA compliance** card, which is where self-serve HIPAA readiness is enabled. It is shown to organization admins who hold the HIPAA management permission. Should that address redirect you to another page, the card is on that page. If you see a dropdown menu at the top but no card, choose **Organization** in the menu. When your organization is eligible and you still can't open the page or find the option, ask an organization admin to complete the setup.